**Expiry and network needs of a sign-in on the host (Claude Desktop on 3P)**

A sign-in on the host means AWS or Google credentials kept on a Linux or macOS SSH machine, which Claude Code uses in SSH remote sessions of Claude Desktop on third-party (3P) 20.12914.0 or later. Claude Desktop can't renew this sign-in. Once it expires, messages in the session fail until the user signs in on the host again. The host also needs network access to the hosts that the sign-in uses, in addition to its route to the inference endpoint.